An accountant advises a small engineering shop that spent the year building prototypes. The owner asks her two things: whether that work could earn a break on taxes, and how large it might be. The shop runs its payroll in Gusto.

The Gusto plugin for Claude, listed in the Claude marketplace on claude.com, includes two tools on this subject, the R&D (research and development) tax credit:

- `check_rd_credit_qualification`
- `calculate_rd_tax_credit`

Their names match the owner's two questions. The first, `check_rd_credit_qualification`, is named for checking qualification for the credit, and the second, `calculate_rd_tax_credit`, is named for calculating it. Both belong to the same plugin that connects Claude to a Gusto account for querying and analyzing payroll and people data, alongside tools such as `list_payrolls` and `list_employees`.